Samuel codes on an ARM-based laptop, his colleague uses Windows, and both are about to try Claude Code cloud sessions. They ask whether each session will mirror the machine that started it, and whether they need to install compilers and upload the project first.

In an Anthropic-hosted cloud environment, the starting machine makes no difference. Each session gets a fresh virtual machine running Ubuntu 24.04 on x86_64, regardless of the user's own operating system and CPU architecture. The repository is already cloned, and common toolchains are pre-installed. Scripts for the session should therefore target that Linux system.

The exception is an organization that routes sessions to a self-hosted environment. Those sessions run on the organization's own runners, and the tools available are the ones its runner image provides.